The system prompt is the place to discourage Claude from grouping tool calls that rely on one another. With parallel tool use on the Claude API, one response can contain several `tool_use` blocks, and some may appear to depend on others in the same batch. Adding the following sentence reduces how often dependent calls show up together:

```text
Only batch tool calls that are independent of each other.
```